A library's catalogue tool on an MCP server has an optional "branch" argument that gets copied into a request header. Mei, who writes the client, isn't sure what to send when the patron picks no branch, so she sends an empty header or the word `null`.

Neither is right under the Model Context Protocol (MCP) Streamable HTTP transport, version 2026-07-28. A parameter annotated with `x-mcp-header` is mirrored into an `Mcp-Param-{Name}` header only when it has a value. Two cases produce no header:

- The parameter's value is `null`.
- The parameter is not in the call's arguments at all.

In both, the client MUST omit the header, and the server MUST NOT expect it. If the property carries `"x-mcp-header": "Branch"`, Mei leaves `Mcp-Param-Branch` off the request entirely, and the server must not treat its absence as an error.